**Is Claude Mythos 5.2 a more powerful tier above Claude Fable 5.2? Wondering if we're missing out.**

No, the two models have the same capabilities. What separates them is who can use them. Claude Mythos 5.2 is the counterpart to Claude Fable 5.2 for organizations that Anthropic has verified through one of its verification programs, such as the Cyber Verification Program, and it is available only to those organizations.

If you run Claude Mythos 5.1 today, don't assume the new version is ready to call. Confirm that your organization has access to Claude Mythos 5.2 first, and only then change the model ID, as in this Python snippet:

```python
model = "claude-mythos-5-1"  # Before
model = "claude-mythos-5-2"  # After
```